A developer of a C# screenwriting tool uploads draft scripts to Claude with a one-hour lifetime. While writing the settings screen, they draft a tooltip reading "Your draft is guaranteed to be erased after an hour" and wonder whether the time limit backs that up.

The time limit does not support that wording. In the Claude Files API, expiry is set with `ExpiresInSeconds` at upload through `client.Files` in the Anthropic C# SDK (12.41.0 or later, no beta header), and 3,600 seconds is the shortest allowed value. After a file expires, a message that references it fails. Expiry, however, isn't a guaranteed-deletion control, so it should not be treated as a promise that the data has been deleted.

The developer drops the guarantee from the tooltip and reads Anthropic's File expiration documentation before relying on expiry for data handling.